**Is there a way to look at SEO data like keywords and backlinks without leaving Claude?**

Yes. The Claude marketplace on claude.com lists an Ahrefs plugin, described as "SEO & AI search analytics". SEO stands for search engine optimization, the work of improving how a site appears in search results. With the plugin added to Claude, you can research keywords, analyze backlinks (links from other sites that point to yours), track rankings and monitor brand visibility. Its coverage spans traditional search and AI platforms alike, so it is not restricted to classic search engine results. The marketplace listing for Ahrefs includes an "Add to Claude" button.